News on legal technology and on how AI is regulated can be followed through two open RSS feeds. Coverage of legal tech that extends to the regulation of legal AI comes from `https://www.lawsitesblog.com/feed`, which is Bob Ambrogi's LawSites. Legal tech and AI regulation news comes from `https://www.artificiallawyer.com/feed/`, which is Artificial Lawyer. Anthropic's claude-for-legal regulatory-legal plugin lists the pair among secondary sources in the catalog for its reg-feed-watcher skill, so their reports serve as leads to confirm with the regulator.